Before moving a small TypeScript API to new hosting, Yusuf audits three workarounds around its Claude client for Amazon Bedrock. One loop waits longer after each failed call. One switch statement picks the endpoint address per deployment. One comment warns about running the client outside a regular server.

Each has a counterpart in the history of `@anthropic-ai/bedrock-sdk`, Anthropic's TypeScript Bedrock SDK:

- Version 0.3.0 (2023-10-25) changed the client's retry behavior to exponential backoff, in which waits grow between attempts.
- Version 0.6.0 (2023-12-06) added reading the base URL from an environment variable.
- Version 0.23.0 (2025-07-21) improved edge runtime support.

Since the new host is an edge runtime, Yusuf should upgrade to 0.23.0 or later, which comes after all three changes. He can then retest whether each workaround is still needed.